**How do I stop Claude Desktop from running SSH Code sessions on hosts where our sandbox can't start?**

Set `sshHostSandboxUnavailable` to `refuse` in Claude Desktop's configuration. In an SSH remote session, Claude Code runs on the remote host, so the sandbox that your organization's policy asks for has to start on that machine. With `refuse`, a Code session over SSH is stopped on a host where that sandbox can't start.

If you leave the key unset or set it to `warn`, the session runs anyway. The user sees a warning, and shell commands can run outside the sandbox. Some cases still let sessions run under `refuse`, for example when your configuration asks for no sandbox or when the host's own Claude Code managed settings replace your policy.